The manager of a small dental lab asks Claude whether next month's wages are covered, but none of his connected tools shows what is in the bank. Under the cash-flow-snapshot skill in Anthropic's Small Business plugin, Claude must always establish the starting cash balance, because "will I make payroll" is a question about the balance rather than the net of inflows and outflows.

Claude either pulls the balance from a connected source or asks: "What's in the business account right now, and as of what date?" It is told never to assume a figure. If the manager does not know and nobody else does either, the output is headed "no opening balance — net change only," and cash-on-hand is dropped from the risk flags.